**My agent on Claude Haiku 5.5 works out its plan while thinking and never states it. Will a custom compaction prompt capture that plan?**

No. On certain models, setting `instructions` on the `compact_20260112` edit (threshold compaction, beta in the Claude Messages API) makes Claude summarize from the visible conversation alone. A detail found only in an earlier thinking block, like your unstated plan, doesn't reach the summary. The affected models are:

- Claude Haiku 5.5
- Claude Sonnet 5.5 and Claude Sonnet 5.6
- Claude Opus 5.5 and Claude Opus 5.6
- Claude Mythos 5.1 and Claude Mythos 5.2
- Claude Fable 5.1 and Claude Fable 5.2

When the summary needs those details, leave `instructions` (C# and Go: `Instructions`) unset so that the model's default prompt is used.